An organization exporting OpenTelemetry spans from the Claude API can send a collector the spans of all its workspaces, of a chosen few, or of all except a chosen few. Covering everything needs no list, so that form, `type: "all"`, takes no `workspace_ids`; be aware that updating a destination to it clears any workspace list the destination had. This choice is made with the `workspaces` parameter of the beta telemetry destination resource.